**Finding PagerDuty users and the access some user calls need**

Searching for a PagerDuty user by name or email uses the `query` parameter, with `team_ids[]` as a team filter and `include[]` adding `contact_methods`, `notification_rules`, `teams` or `subdomains`, all on `GET /users`. Two related calls carry access conditions, as Anthropic's claude-tag-plugins repository notes in the pagerduty-api skill reference. Viewing or deleting someone's active browser/app sessions is for admins, through `GET/DELETE /users/{id}/sessions`. Identifying the current user requires authentication with a user token, and the call is:

```
GET /users/me
```